Mei-Ling runs a product-catalog pipeline for an online furniture shop. Her request already carries several output settings. For the backup model that takes over after a decline, she wants to adjust one of them, and she worries that doing so will wipe out the rest.

The Claude API's beta Messages API merges the settings instead. On a `/v1/messages` request, the `fallbacks` list names substitute models to try when the requested model declines for policy reasons. Each entry has an optional `output_config` field, a `BetaOutputConfig` object or null, which holds output parameters for the fallback attempt that uses that entry's `model`. It is combined with the request's `output_config` one field at a time.

Mei-Ling can give the entry an `output_config` containing the field she wants changed. Like the entry's other overrides, it applies to that attempt only and is validated as if the request were made to the substitute model.